Sett-generated ads powered by Claude accounted for 90% of one game studio's ad spend, according to Anthropic's case study on Sett, which makes playable ads for mobile games. For that same studio, the top two ad concepts commanded about a quarter of all spend and delivered the highest return on ad spend. These figures describe a single customer.